The Default Workspace is the single workspace that setup creates inside your Anthropic organization for Claude Models on Google Cloud (Anthropic managed), the Claude API run by Anthropic and reached through a Google Cloud project. It differs from later workspaces in two ways: you can't rename it and you can't archive it. To add more workspaces, open the Claude Console and go to **Settings > Workspaces**. That page also holds the rename and archive actions for every workspace you add.